**Coming from Claude Sonnet 5.5, not an Opus model. Does the context editing check for Claude Opus 5.6 still apply to me?**

It does. If your Messages API agent uses context editing, confirm that it saves tool results before you move it to Claude Opus 5.6. The check covers two Sonnet models, Claude Sonnet 5.5 and Claude Sonnet 5, as well as Claude Opus 5.5, Opus 5, Opus 4.8, Opus 4.7, Opus 4.6, Opus 4.5 and Opus 4.1. Claude Sonnet 5.6 is the one starting model whose migration steps leave it out. An agent that doesn't use context editing can skip this item, whichever model it runs on today.